A founder preparing a three-year forecast for investors typed today's per-seat cost for Claude into every future month of her spreadsheet and treated the row as fixed. Her co-founder asked whether that number was guaranteed.

It should be treated as an assumption. Claude Team plan prices and plans are subject to change at Anthropic's discretion. Published figures, such as the $25 per Standard seat used in Anthropic's monthly billing example for US customers, are monthly prices that are subject to change, and they exclude taxes. The founder can keep the seat price in a single input cell, mark it as an estimate, and refresh it from claude.ai/upgrade, which shows current pricing for her location. Because plans themselves can change as well as prices, she should confirm the plan details again whenever she updates the forecast.